Priya, a platform engineer at a logistics firm, tested usage monitoring with a collector running on her own laptop. Local coding sessions showed up on her dashboard, but sessions on the team's remote development machine sent nothing.

The cause is the collector's address. In an SSH remote session, Claude Code runs on the remote host, and Claude Desktop passes it the OpenTelemetry export settings `otlpEndpoint`, `otlpProtocol`, `otlpHeaders`, `otlpResourceAttributes` and `otlpContentCapture`. The exception is a collector whose address is `localhost` on the device, meaning the computer running Claude Desktop. In that case the settings don't reach the host. Priya needs a collector address other than `localhost` on her laptop for the export settings to be passed along. Remote sessions use the same `service.name` as local Code sessions, so that value alone won't tell the two kinds apart.